Seventh-grade teacher Priya Raman is planning a day on the causes of World War I and wonders whether she should still read everything aloud and explain who wrote each document. The grades 6–8 guidance in the social studies file of Anthropic's `k12-lesson-plan-creation` skill expects more independence than that. Background knowledge arrives as assigned reading or lecture notes, which students should be able to read and annotate on their own. The primary sources are more complex: letters, speeches, political cartoons and data. Students are expected to do basic sourcing independently, and they answer the analysis questions in writing. Vocabulary work emphasizes disciplinary terms, with "corroborate," "perspective," and "contextualize" given as examples. A lesson built with this skill, which is included with Claude for Teachers, would therefore leave the annotating and the basic sourcing to Priya's students.